One shared settings file drives both bots at a language school: a placement-test grader on `claude-opus-5-5` and a timetable helper on `claude-haiku-4-5-20251001`. The developer wants to control whether Claude reasons before replying and assumes that a single value will behave alike in both.

On the Claude API, that reasoning is the thinking feature, configured with the `thinking` field. What a given value does depends on the model, so the setting has to be chosen and checked per model. The thinking types include adaptive, extended (deprecated), `"between_tools"` and `"disabled"`.

Timing matters for the timetable helper, which calls tools. A tool loop is one assistant turn and runs with one thinking setting, so `thinking` should change only after the turn finishes. A change between a call and its result raises no error, but that request is served with thinking off. Looking for `thinking` blocks in the response confirms whether Claude thought.